# Scoping a chargeback request: which breakdowns can we deliver?

Finance asked for September's Claude spend four ways. Each item below is assessed against `GET /v1/organizations/analytics/cost`, part of the beta Usage and Cost Analytics API.

**1. One number for the month.** Deliverable for any organization. Send the date range and nothing that splits it, meaning no `group_by[]` and no `time_bucket_width`:

```text
starting_at=2026-09-01T00:00:00Z&ending_at=2026-10-01T00:00:00Z
```

A single row comes back. Its `amount` is a decimal string in cents, so `"41280.000000"` means $412.80 USD.

**2. Spend by claude.ai project.** This uses `group_by[]=claude_project_id` or project tags. It depends on being a Claude Enterprise organization that has access to project tags, and anyone else who groups or filters this way receives a `400` error. If finance later wants chat and session tags included, the project tag rules apply to those too.

**3. Spend by team.** This uses `rbac_group_id`. Confirm first that teams are available to the organization, since otherwise the call returns an error instead of rows with `null`.

**4. Spend by child organization.** This uses `organization_id`, optionally narrowed by the `organization_ids` filter. Both return an error unless the caller holds a parent organization's key, which is a `read:analytics` key created at the parent organization level.

**Combining the breakdowns.** `group_by[]` accepts up to five dimensions, and the response has a row for each combination, so team by model uses two of the five. Combining items 2 and 4 needs its own check, because parent organization keys follow separate rules for projects and project tags.